**Before querying Claude Enterprise members by email, should my code lowercase the address and strip plus tags? I assumed the match was exact.**

That cleanup isn't needed. The `email` filter on the Admin API's `GET /v1/organizations/users` ignores letter case and tolerates common variants of the same address. For example, `jane+hiring@example.com` matches the member `jane@example.com`. Use an Enterprise Admin API key with the `read:members` scope. In the Python SDK:

```python
import anthropic

client = anthropic.Anthropic()

users = client.organization.users.list(email="jane@example.com")

for user in users:
    print(f"{user.id}: {user.email} ({user.role})")
```

The filter is part of the list call, so you still loop over the result to read the member's `id`, email and role.